Updating an old watchlist, a family office analyst sees a medical device maker, a social app and a logistics startup that she followed years ago, and she asks whether they still belong in a fundraising search. The S&P Global plugin's funding-digest skill, in the anthropics/financial-services repository, excludes all three as seeds, the starter companies listed in its sector seed reference, `sector-seeds.md`.

The reference gives a reason for each. Shockwave Medical was acquired by Johnson & Johnson in May 2024 and is now a subsidiary with no independent funding rounds. BeReal was acquired by Voodoo in June 2024 and is now a subsidiary. Convoy shut down operations in October 2023. Convoy's identifier still resolves and its historical rounds are available, but no new activity will appear for it.